**`pause`, `unpause` and `archive` on a deployment**

`pause` on a Claude Managed Agents deployment stops future scheduled triggers. Sessions already in flight keep running, and manual runs still work while the deployment is paused. `unpause` resumes from the next occurrence of the schedule, and runs missed in the meantime are not backfilled. `archive` differs from both in that it is terminal. The Sentry triage quickstart in `anthropics/claude-quickstarts` lists this distinction among its gotchas under the heading "`pause` is not `archive`".